**A January version string with a March date**

*Our notes list `text_editor_20250124` under March 13, 2025, which looks like a typo given the digits. Is it? And did it do more than the 2024 tool?*

Your notes match the change log for Claude's text editor tool. The entry for `text_editor_20250124` is dated March 13, 2025, the day standalone documentation for the tool was introduced.

Functionally, the version added nothing over its predecessor. It was optimized for Claude Sonnet 3.7 and had capabilities identical to `text_editor_20241022`, the initial release from October 22, 2024. Both versions let Claude view, create and edit files through the same five commands: `view`, `create`, `str_replace`, `insert` and `undo_edit`.